**`5xx` responses during an authorization outage in MCP**

A `5xx` status is what a protected Model Context Protocol (MCP) server should return when it can't reach the JWKS endpoint, where it downloads keys, or the token introspection endpoint. A `401` would make users log in again, and that doesn't fix the problem. The TypeScript and Python example servers in the MCP authorization guide return `5xx` in this case. The C# example does so only until it has downloaded the keys once.